Two engineers at the same Enterprise company sit side by side. Fatima can set up recurring cloud jobs from her Claude Code terminal. Owen, newly moved from a contractor group, signs in with his claude.ai account and finds the command unavailable.

Their company manages access with custom roles, and the difference lies there. The command, `/schedule`, creates cloud scheduled tasks: saved prompts, repositories and connectors that Claude Code runs automatically in the cloud. The feature is in research preview, including on Enterprise plans. In an Enterprise organization that uses custom roles, `/schedule` is unavailable when none of a member's roles includes the scheduled tasks permission under **Remote sessions**.

Owen should ask an Owner to add that permission to one of his roles. The web page at `claude.ai/code/routines` isn't a way around this, because it also requires that the organization's roles allow scheduled tasks.